**Finding every tool call, including those made while disconnected**

A client that must never miss a tool call has two jobs once a Claude Managed Agents (beta) agent can continue working while its tools run. First, it discovers calls through an open event stream, or by also listing events for sessions in the `running` state, instead of waiting on a webhook. Second, after a dropped connection it reads the earlier events and answers whatever the agent called in the meantime. Both duties come with the `async_tools` session setting.